`client.beta.sessions.events.send()` delivers events to an existing Claude Managed Agents (beta) session from TypeScript. Its first argument is the session ID, and its second is an object with an `events` array. A user message is an event with `type: "user.message"` whose `content` is an array of blocks, here a single text block. Open the session's event stream before this call, since the stream carries only events that occur after it opens.

```typescript
await client.beta.sessions.events.send(session.id, {
  events: [
    {
      type: "user.message",
      content: [{ type: "text", text: "Review the auth module" }],
    },
  ],
});
```